Claude for Life Sciences is an Anthropic industry solution, one of a set of specialized resources and connectors for regulated and vertical industries. It includes getting-started material and six connectors, which are integrations that link Claude to external tools and data sources. Those connectors are for BioRender, PubMed, Benchling, Synapse.org, 10x Genomics and Scholar Gateway.